Setup for a Claude pooled budget suggests an amount, and it bases the suggestion on the group's recent usage. A pooled budget is one monthly amount shared by the members of a group, and Anthropic lists the feature under the Enterprise account type. The suggested figure relates to that shared monthly amount and reflects how much the group has recently been using Claude.